A command written into CLAUDE.md, the file that gives Claude Code project context, should be ready to copy and paste exactly as it appears, such as `npm install`, and not be a vague description of a step. The standard applies to every documented command: "All documented commands should be copy-paste ready". That wording is the "Actionable commands" tip of claude-md-improver, the auditing skill in the CLAUDE.md Management plugin in Anthropic's claude-plugins-official repository.